**Q: I want to add my own presentation tools to the commerce-agents `ShoppingAgent`, and my app has its own endpoints for viewing and deleting memories. Is there a hook for each?**

There is one for each. In the `shopping_agent_runtime` package of anthropics/commerce-agents, `extra_presentation_tools` appends your deployment's `PresentationExtension`s to the agent's tool array.

For memory, `agent.memory` (where `agent` is your `ShoppingAgent` instance) is the deployment's `MemoryRuntime`. A host application with its own memory routes reads and deletes through `agent.memory.store`, so your viewing and deleting endpoints should go through that attribute. Separately, the constructor accepts an optional `memory_store`, a `commerce_common.memory.MemoryStore`.